**How to turn on and shape Claude's legacy memory**

Claude's legacy memory, still used by a small number of Team and Enterprise organizations, summarizes your chats outside of projects into a memory summary that gives context to new standalone conversations. Each project has its own separate summary. Legacy memory applies on the web, Claude Desktop and Claude Mobile, and is not currently available for Cowork.

1. **Switch it on.** Open Settings > Your Claude (Settings > Capabilities in the older Settings layout) and turn on the memory toggle. On an Enterprise plan, this works only after an Owner has enabled memory for the organization.
2. **Know what gets kept.** Memory concentrates on work context that helps collaboration: your role, projects and professional context, your communication preferences and working style, your technical preferences and coding style, and the details of projects and ongoing work.
3. **Read the summary.** In Settings > Your Claude, select "Manage" next to Your memory. In the older layout, click "View and manage memory" under Settings > Capabilities. The Manage memory modal shows everything Claude remembers about you.
4. **Edit it there.** Ask Claude to change the existing summary, or click the pencil icon in the summary's lower left corner to add custom instructions to memory.
5. **Or edit it from a chat.** Tell Claude what to remember without leaving the conversation. The change applies to your very next conversation, with no wait for the daily synthesis.
6. **Switch it off when needed.** Memory and past chat search, the paid-plan feature that lets Claude look up earlier conversations on request, can both be disabled and re-enabled at any time on the same settings page.